**Workflows and workflow runs: two Managed Agents terms**

A *workflow*, in the dynamic workflows feature of Claude Managed Agents (beta), is a program written by the agent itself. It runs many agents in phases and merges what they return. A *workflow run* is the server's background execution of that program, during which the agent may carry on working or end its turn. Because a run's agents can be active simultaneously, a long job can finish earlier than it would with one agent handling each piece in sequence. The feature needs the `multiagent_20261001` type, which Amazon Bedrock doesn't offer.